`windows.srtWin.path` is the setting in the Anthropic Sandbox Runtime (srt) that holds the path to the `srt-win` binary on Windows. When it is omitted, srt resolves the packaged `vendor/srt-win/<arch>/srt-win.exe`. It is set when `srt-win`'s CLI is embedded into a multicall binary. Spawns then pass `--srt-win` as `argv[1]`, so that the embedder's dispatcher can route the call to `srt_win::run_from_args`.